**Matching model size to the research role**

Searching, reading and extracting use many input tokens and little hard reasoning, whereas planning and synthesis are where the large model spends its tokens. Claude Managed Agents (beta) lets each role run on its own model, and a worker's tokens are billed at that model's rates. In the research example, reading belongs to "Web researcher", set up with `model="claude-haiku-5-5"`, and planning and synthesis belong to "Research lead", set up with `model="claude-opus-5-6"`. Each takes one `client.beta.agents.create(...)` call in the Python SDK. Order matters: the lead lists the worker by `worker.id`, a value that exists only after the worker's call has returned.